An editor runs a newsletter agent from her laptop. Three "send to this list?" questions arrive together, and she also worries that quitting will cut off a mailing halfway.

Calls can run at the same time in a Claude Managed Agents session created with `async_tools={"type": "enabled"}`, so the Python client uses threads, configured differently for the two jobs. Approvals take a `threading.Lock`, so she sees one question at a time. They run in daemon threads, which means an unanswered question doesn't hold up the program's exit. Custom tools run in non-daemon threads, so a mailing in progress finishes first.

```python
approval_lock = threading.Lock()

# inside confirm(call); approve() is your own code
with approval_lock:
    result = "allow" if approve(call) else "deny"

# in the event loop
threading.Thread(target=confirm, args=(event,), daemon=True).start()  # approval
threading.Thread(target=run, args=(event,)).start()                   # custom tool
```

Here `confirm` sends the decision and `run` executes the tool and sends its result.